# Worked example: Claude Code telemetry across many machines

An administrator collects OpenTelemetry data from Claude Code on a group of developer machines. She has four goals: tell the machines apart, see which managed settings applied, match a backend that expects cumulative metrics, and refresh dynamic headers every 15 minutes.

```bash
export CLAUDE_CODE_ENABLE_TELEMETRY=1
export OTEL_METRICS_EXPORTER=otlp
export OTEL_LOGS_EXPORTER=otlp
export OTEL_RESOURCE_INCLUDE_HOST=1
export OTEL_LOG_MANAGED_SETTINGS=1
export OTEL_EXPORTER_OTLP_METRICS_TEMPORALITY_PREFERENCE=cumulative
export CLAUDE_CODE_OTEL_HEADERS_HELPER_DEBOUNCE_MS=900000
```

The first line is mandatory because it enables collection. The next two choose exporters. Metrics can use `otlp`, `prometheus`, `console` or `none`, and logs/events can use `otlp`, `console` or `none`. Several types may be listed with commas, and `none` disables a signal. The collector's endpoint and protocol are configured separately.

`OTEL_RESOURCE_INCLUDE_HOST=1` puts the machine's name and ID into the resource attributes of metrics, events and traces. It is off by default and needs Claude Code v2.1.326 or later.

`OTEL_LOG_MANAGED_SETTINGS=1` enriches the managed settings resolved events with two things: the managed settings in redacted form, and a SHA-256 digest of the settings before redaction. This one is also off by default and requires v2.1.274 or later. She keeps it out of project and local settings, since a value in either place doesn't turn it on. A machine on v2.1.300 meets this requirement but not the one for the host attributes.

The temporality line overrides the default of `delta`. A backend that works with delta metrics wouldn't need it.

The last variable is the interval at which Claude Code refreshes dynamic telemetry headers. Its default is 1740000 ms, or 29 minutes, and `900000` brings that down to 15.